**`/color`, `/btw`, `/simplify` and `/loop` in Claude Code**

`/color` and `/btw` are built-in commands of Claude Code. `/simplify` and `/loop` belong to a different category: they are bundled skills, which ship with the Claude Code CLI. All four are typed with a leading slash and all four come with Claude Code, but only the first pair are commands built into the product, while the second pair are delivered as skills.